A shell script for a newsroom's headline tester calls Claude in Amazon Bedrock with cURL, signing each request with AWS credentials. The developer has now received a bearer token, which AWS calls an Amazon Bedrock API key, and is unsure what to add to the command and what to delete.

In direct HTTP requests to `/anthropic/v1/messages` on the `bedrock-mantle` endpoint, the token takes the place of the signature. Either of these headers can carry it:

```
x-api-key: <token>
```

```
Authorization: Bearer <token>
```

The request-signing parts then come out of the command. These include the `x-amz-security-token` header and cURL's `--aws-sigv4` and `-u` options. Both short-term and long-term tokens are sent this way. Since the script was already able to sign, the developer should weigh AWS's recommendation to sign with temporary AWS credentials whenever possible before converting it.